While a spreadsheet-cleanup agent is busy calling tools, the analyst clicks "skip the archived tabs." The app forwards that request to the agent straight after the latest tool results, but the agent, running on Claude Opus 5.6, sometimes carries on through the archived tabs anyway.

The app sends the note as a mid-conversation system message, a `role: "system"` entry appended to `messages[]` in the Claude API, which needs no beta header. Claude Opus 5.6 might ignore such a message when it follows tool results, unless the message names where it came from. The fix is to open the application's own text with a line that does so:

```json
{"role": "system", "content": "This app received the following while you were working. The analyst asks you to skip the archived tabs."}
```

The message still goes after the `role: "user"` message carrying the tool results, and whether it can be sent also depends on the platform.